Your organization's own restrictions can keep the tunnel client of an MCP tunnel in Claude Enterprise from getting through. An egress address may be absent from the IP allowlist, which an Owner can correct. A forward proxy may refuse WebSocket upgrades, or its Tenant Restrictions list may leave out the organization that the tunnel belongs to. Review whichever of these you use, and skip issuing another token, since that changes nothing here. These are the checks to run when the tunnel client logs `HTTP 403 Forbidden`.